**Controls in the Anthropic–HCLTech partnership**

HCLTech, a global technology company, provides solutions for financial services, manufacturing, life sciences and healthcare, technology, semiconductor, telecom and media, retail and CPG, and mobility and public services. When Anthropic announced its partnership with HCLTech on October 21, 2026, it characterized these as environments in which a mistake is expensive and every change has to be reviewed, logged, and approved. Anthropic said the partnership was built to put Claude into that work with controls designed for such environments.

Two of the announced plans show what those controls were to look like. The first applies before deployment. Working through a dedicated Anthropic Business Unit and Center of Excellence, HCLTech's forward-deployed engineers would set up secure sandbox environments. A client could use a sandbox to try Claude against its own systems and data ahead of deploying it.

The second applies to day-to-day operations. HCLTech would integrate Claude and Claude Code into AI Force, its platform for running clients' IT services, with policy guardrails and exception handling. Routine work would go to agents, while high-impact changes would be overseen by HCLTech engineers.

Daniela Amodei, Co-founder and President at Anthropic, tied the partnership to trust in the same announcement. "AI can only be as useful as it is trustworthy," she said, adding that Anthropic builds Claude so that companies have the confidence to bring it into their most sensitive and valuable work. She noted that HCLTech manages systems of that kind for banks, hospitals, telecom companies and manufacturers.